Kwame maintains the IT systems of a school district. He already has an app that reads each campus's basic record in Zoom Phone, and now he wants it to view, add, change and remove the configuration attached to a campus. He asks whether his existing permissions name the right thing.

Site settings have their own resource. In the granular scopes reference of the Zoom plugin in Anthropic's knowledge-work-plugins repository, which pairs Zoom API endpoints with OAuth permission strings, Zoom Phone site settings use `site_setting` scopes rather than `site` scopes. Getting a phone site setting uses `phone:read:site_setting`, adding one uses `phone:write:site_setting`, updating one uses `phone:update:site_setting`, and deleting one uses `phone:delete:site_setting`. Each takes an `:admin` or `:master` suffix.

The `:master` versions look like this:

```
phone:read:site_setting:master
phone:write:site_setting:master
phone:update:site_setting:master
phone:delete:site_setting:master
```